**Q: We're signing several enterprise customers who use Claude. I assume each needs its own OAuth app for our connector so their access stays separate?**

No, a Claude connector doesn't need a separate OAuth application per enterprise customer. Unless your listing asks for credentials at connection time, enterprise customers connect through the same OAuth application as everyone else. To control what each person can reach, use your service's own per-user permissions instead of a per-tenant OAuth app.

Some cases work differently. A listing that asks for credentials at connection time has each customer supply its own OAuth client, and an administrator adding your server as a custom connector can enter one too. An organization can also use auto-connect, which replaces the interactive consent step with a signed identity assertion.